**When synced plugins download in Cowork and cloud sessions**

Cowork and cloud sessions each fetch synced plugins, the ones turned on for your claude.ai account by you or your organization, at a defined moment. In Cowork, Claude Code downloads them into the session's own environment when the session starts. In a cloud session, the download happens when you start a session or when Claude starts a thread in your project.